`/litigation-legal:portfolio-status` and `/litigation-legal:matter-briefing [slug]` are two commands in the `litigation-legal` plugin from Anthropic's anthropics/claude-for-legal repository. The first produces a portfolio rollup showing risk distribution, upcoming deadlines and stale matters. The second produces a deep briefing on the one matter named by `[slug]`, read-ready before a call with the general counsel (GC) or with outside counsel.